The fingerprint printed by a pest control company's tunnel install doesn't appear anywhere on the page the Owner is looking at, yet the dispatch assistant has connected through it before. The team is checking its Claude Enterprise MCP tunnel after a token leak.

A proxy can use an old certificate authority (CA) that the fingerprint command doesn't print. With the Owner's help, the engineer adds the old fingerprint from company records to the list of expected CAs in either of two cases:

- A CA replacement failed or is unfinished, or a CA was lost, and a proxy, even one on an added host, might still serve the old server certificate.
- An install that has ever connected to this tunnel prints nothing, or prints a fingerprint that an Owner can't find under **Certificates**.

This install matches the second case, so the recorded old fingerprint goes on the list.